**Namespace subdirectories: when to use them**

Namespace subdirectories are folders inside a Claude Code plugin's `commands/` directory, such as `review/` or `deploy/`, that group related slash commands logically. The command-development reference in the plugin-dev plugin (anthropics/claude-plugins-official) recommends using them when a plugin has 5 or more commands. Its example places `security.md` and `style.md` under `review/`, and `staging.md` and `prod.md` under `deploy/`.